Some web projects value getting a meeting running quickly more than shaping its look, are fine with the meeting taking the whole page, and want the Zoom interface people already know. For projects like these, the advice in the Zoom plugin's `zoom-meeting-sdk-web` skill is to choose Client View, one of the two integration options in the Zoom Meeting SDK for Web (the other being the embeddable Component View).